**`Couldn't install: <plugin> (<reason>)` and `Failed to install: <plugin> (<reason>)`**

These two messages are the summary Claude Code prints when the `/plugin` menu closes after a failed install. `/plugin` is the interactive panel you open inside a Claude Code session. Either line means that you selected plugins to install there and none of them installed. The placeholder `<plugin>` holds the plugin's name, and `<reason>` in parentheses says what went wrong. Fix whatever that reason names.